Accuracy looks excellent on a restaurant-review classifier that calls the Claude API, yet its owner has a nagging feeling that most test reviews are glowing and that several are copies with one word changed. Scrolling through the file neither confirms nor dispels it.

The first tier of an eval audit answers with numbers. Write a short script that loads every case in the set and reports:

- the duplicate rate, counting exact copies and near duplicates;
- the balance of labels or categories, here positive, mixed and negative;
- the distribution of prompt lengths;
- the distribution of expected-answer lengths.

Because the script covers all cases instead of a sample, it is exhaustive, and it is cheap to run. A lopsided label count would show the skew he suspects, and the near-duplicate figure would show how many reviews repeat.